To find issues in terminology-heavy Japanese documents and propose corrections, one approach is to put the document and a checklist together in the prompt. Financial documents are the example given in Anthropic's case study of the complex material handled this way. The case study describes this as part of how the Claude document review system in Amazon Bedrock operates at Nomura Research Institute (NRI), a Japanese consulting and IT solutions firm.